**Q: As an admin, I declared a plugin marketplace in managed `extraKnownMarketplaces`. What happens to users who already added one with the same name from somewhere else?**

Claude Code 2.1.321 (November 9, 2026) gave the declared marketplace priority. A declared name can't be added from another source, an entry that came from elsewhere is hidden, and plugins that the declared marketplace lists are reinstalled from it. When the declared marketplace takes over from an undeclared source, what the user had is set aside on two schedules. Saved data is set aside for `cleanupPeriodDays`, while options and secrets stay set aside until this command is run:

```
claude plugin restore-set-aside
```